**I'm on a Team plan and close to my monthly spend limit. Will `/ultrareview` warn me before I start a review?**

Its cost confirmation does cover this case. Claude Code 2.1.330 (November 20, 2026) improved the confirmation that `/ultrareview` shows on Team and Enterprise plans: it says how much of your monthly spend limit is left when that amount is less than a review usually costs.

Note the condition. The remaining amount is mentioned when it falls below the usual cost of a review, so read the confirmation before you accept it. The improvement was listed for Team and Enterprise plans, and `claude --version` tells you which release you have installed.